**Client-side compaction kills thinking deep into some chats; a timestamp in `system` kills it almost immediately. Compaction feels scarier. Start there?**

Probably not; let turns of reasoning lost decide. For preserved thinking on the Claude API (Claude Haiku 5.5, for example), take the replay probe's per-conversation summary, produced by replaying your conversations and counting dropped thinking blocks. It gives each conversation's first-break diagnosis and its `distinct_dropped_blocks`. Group conversations by the pattern in that diagnosis and add up `distinct_dropped_blocks` within each group. The highest total is fixed first. A conversation that breaks early loses more blocks than one that breaks late, so a cause that breaks all conversations at turn 2 ranks above one that breaks a tenth of them at turn 30.